An automation engineer resumes Claude Code jobs from a script using `-p` and `--resume`. On an older install, the resumed job sat in the starting directory, and when Claude tried to leave its isolated copy of the repository, it was told there was nothing to leave.

The version explains it. The isolated copy is a worktree, and `ExitWorktree` is the tool Claude calls to leave one. Before Claude Code v2.1.212, a non-interactive resume stayed in the starting directory, and `ExitWorktree` reported that there was no active worktree session to exit. From that version on, a session that ended isolated and wasn't exited returns to its worktree, and Claude can leave with `ExitWorktree` when the session has that tool. With `permissions.blockWritesOutsideWorkingDirectories` on, Claude Code removes that tool or refuses calls to it.